A platform lead at a software startup, Devraj, wants his developers to reach their Claude Console organization with their company Ping Identity credentials. Before booking time with the identity team, he wants to check that his account even qualifies.

Ping Identity single sign-on for Claude, through PingOne or PingFederate, has two account-level prerequisites. First, the organization must be a Claude Team plan, an Enterprise plan, or a Console organization that has a parent organization. A Console organization without a parent organization does not meet the requirement, so Devraj needs to confirm his has one. Second, the company's domain must be verified in Claude's Identity and access settings. Once both conditions hold, he can move on to configuring the Ping side of the connection.